**Trust required for a request hook**

A request hook, the `request` executable that Claude Code's self-hosted Agent Proxy runs before Anthropic's check, has access to sensitive material. It sees each session's `Authorization` header and request bodies, and it can read the proxy's own files, including the proxy's key. For that reason, install only a hook you trust, and don't let it log or store any of these.